A contributor knows that his change to the Anthropic Terraform provider will force some users to edit their setups, so he announces it openly and hopes that honesty will ease the review. He marks the pull request title with `!` and adds a `BREAKING CHANGE:` note.

The review comes back blocking anyway. Under REVIEW.md in anthropics/terraform-provider-anthropic, neither marker lowers the severity of a finding, because a declared break costs Terraform users just as much as an undeclared one. The declared break gets the same finding, rated Important and to be fixed before merge, and the reviewer spells out the compatible alternative in it.

This does not mean the change can never ship. REVIEW.md leaves shipping a break anyway to the maintainers' call. The job of review is to make sure that doing so "is never the easy path."